# Recipe: building a Claude batch request list from a PHP array

Batch requests are often generated from data instead of being typed by hand. This recipe turns an associative array into the `requests:` argument for Message Batches in the Claude API PHP SDK, the feature that submits many Messages requests in one call.

**Input.** `$conversations` maps a label of your choosing, such as `'recipe-soup'` or `'recipe-bread'`, to the `messages` array for that request.

**Code.**

```php
$requests = [];
foreach ($conversations as $label => $messages) {
    $requests[] = [
        'customID' => $label,
        'params' => [
            'model' => 'claude-opus-5-6',
            'maxTokens' => 1024,
            'messages' => $messages,
        ],
    ];
}

$batch = $client->messages->batches->create(requests: $requests);
```

**Shape of each element.** There are two top-level keys. One is the ID, and the other is `params`, which contains `model`, `maxTokens` and `messages`. Because `params` belongs to the individual request, the loop writes those three settings once for every conversation.

**Spelling of the ID key.** `'customID'` works, and so does `'custom_id'`. Writing `'customId'` with a lowercase `d` does not: the SDK passes that key along untouched, so the request carries no `custom_id`. In a loop like this one, a single typo would affect every request in the batch.

**Why the label doubles as the ID.** Batch results arrive in no fixed order, which makes the ID the thing that connects an answer to its input. Once polling `retrieve($batch->id)` shows a `processingStatus` of `'ended'`, the label leads straight back to the original conversation:

```php
foreach ($client->messages->batches->resultsStream($batch->id) as $entry) {
    $original = $conversations[$entry->customID];
    // Check $entry->result->type === 'succeeded' before using $entry->result->message.
}
```